**Recommended reading on the Claude Platform page**

Claude Academy's Claude Platform page links to reading material as well as courses. Five articles are on www.anthropic.com: "Building effective agents", "Writing effective tools for agents", "Effective context engineering for AI agents", "How we built our multi-agent research system", and "Contextual retrieval". A sixth link, "Prompt engineering overview", points to platform.claude.com. All six appear under the "Learn more" heading.